**Signature verification on an AI security server**

Signature verification is one of the jobs of an AI security server built for Inference hooks, a feature exclusive to Claude Enterprise organizations. Requests asking the server for an allow or deny verdict are signed, and the server verifies them. The signing secret is managed under **Request signing** in the Inference hooks settings, where **Generate secret** creates the first one and **Rotate secret** replaces it. A rotated secret is revealed once, and the old secret can no longer be retrieved.